**FileChanged hook input in Claude Code**

`FileChanged` is the Claude Code hook event that runs when a watched file changes on disk. Its JSON input carries the common fields that all hooks get plus two of its own. `file_path` holds the absolute path of the affected file. `event` describes what happened, with three possible values: `"change"` when the file was modified, `"add"` when it was created, and `"unlink"` when it was deleted.

```json
{
  "session_id": "abc123",
  "transcript_path": "/Users/.../.claude/projects/.../transcript.jsonl",
  "cwd": "/Users/my-project",
  "hook_event_name": "FileChanged",
  "file_path": "/Users/my-project/.envrc",
  "event": "change"
}
```